**Q: C# and Rust here. What do I look for in the SDK to talk to Claude Platform on AWS?**

In C# it is `AnthropicAwsClient`, and in Rust it is `aws::Client`. Both are language-specific names of the Claude Platform on AWS SDK client, `AnthropicAWS`, which is in beta. The other languages name it like this:

| Language | Name |
| --- | --- |
| TypeScript | `AnthropicAws` |
| Go | `anthropicaws.NewClient()` |
| Java | `AwsBackend` |
| PHP | `Anthropic\Aws\Client` |
| Ruby | `Anthropic::AWSClient` |

Capitalization isn't uniform: Ruby writes `AWS` in capitals, while C#, TypeScript, Java and PHP write `Aws`. These names are for Claude Platform on AWS. Amazon Bedrock has separate clients, `AnthropicBedrockMantle` and `AnthropicBedrock`.